**For an even three-column table on Letter paper with the `docx` library, I worked out 3120 per column. Does that sound right?**

It does, provided the page has 1-inch margins. The docx skill tutorial (docx-js.md) in the resume-generator demo of the anthropics/claude-agent-sdk-demos repository lists precomputed equal column widths for a Letter-size page with 1-inch margins, where the total is 9360 DXA. DXA stands for twentieths of a point, with 1440 to the inch. Its two precomputed sets are:

```javascript
columnWidths: [4680, 4680]        // 2 columns, equal width
columnWidths: [3120, 3120, 3120]  // 3 columns, equal width
```

Each set adds up to 9360. The tutorial also asks that a DXA `width` be set on each `TableCell` in addition to this array.